Briefing: Vouch and Changes to Claude Code Artifacts

**What it is.** The Claude plugin marketplace carries Vouch at claude.com/marketplace/plugins/vouch. Its tagline reads "Stage. Verify. Promote." The listing shows the developer tier as Verified, which means Anthropic has verified the identity of the developer behind it.

**What is included.** One group on the listing holds vouch-init, vouch-promote, vouch-resume, vouch-run, vouch-status, vouch-verify and vouch-witness. A second group holds vouch-adversary, vouch-judge and vouch-stage. Two of these ten deal with candidates, meaning the items being evaluated: vouch-promote from the first group and vouch-judge from the second.

**The gate.** vouch-promote tournament-gates any change to a Claude Code artifact. The candidates it accepts range over prompts, SKILL.md files, subagent definitions, MCP/settings configs, hooks, agent flows and full pipeline.md files. In Vouch, pipeline.md is the file that describes a pipeline's stages.

**The head-to-head comparison.** vouch-judge looks at two candidates, compares them under a named judging criterion, and returns a winner verdict. Two versions of a prompt would be one such pair. Its candidate types largely match those of vouch-promote: prompts, SKILL.md files, subagent definitions, settings/MCP configs, hooks and pipeline.md files.